To gauge how much cacheable prefix a changed request lost, Claude API cache diagnostics supplies an estimate of the input tokens located past the point of divergence. The figure comes from byte lengths measured before tokenization, so it shows scale and should not be used for billing; a mismatch with `usage.input_tokens`, sometimes on the high side, is possible. It accompanies the four `*_changed` reason types as `cache_missed_input_tokens`, as in `{"type": "system_changed", "cache_missed_input_tokens": 41850}`.